**Removing Claude's access to a personal Microsoft account**

To end Claude's access to a Hotmail, Outlook.com, Live, or MSN account, the account holder has two places to act. In their Microsoft account, they can remove the permission they granted. In Claude, they disconnect the Microsoft 365 connector by opening Customize > Connectors. These steps concern personal Microsoft accounts, a connection type that the Free, Pro, Max, and Ultra plans offer.